An engineer maintaining a real-estate listing agent needs to find where the cluster stores the database password. A lookup for `cma-server-db` finds nothing. The deployment dates from release 0.15.0 or earlier and has kept its original naming.

In self-hosted Claude Managed Agents on Kubernetes, `earlierNames: true` in the server values file makes objects keep their earlier names through every upgrade, and that includes three Secrets:

| Secret holds | Documented name | Name to use |
| --- | --- | --- |
| Database password | `cma-server-db` | `cma-onprem-db` |
| Inference provider's credential | `cma-server-upstream` | `cma-onprem-upstream` |
| Server API key and encryption key | `cma-server-keys` | `cma-onprem-server` |

The password is therefore in `cma-onprem-db`. The last row doesn't follow a simple prefix swap: `cma-server-keys` corresponds to `cma-onprem-server`, so a script that only replaces `cma-server` with `cma-onprem` would produce the wrong name for that Secret.